**Additional directories in Claude Code**

An additional directory is a folder that Claude Code can work in besides the one where the session started. Adding one extends where Claude can read and edit files. It does not turn that folder into a full configuration root, and Claude Code does not discover most of the `.claude/` configuration stored there. A few configuration types load as exceptions, such as skills, command files and subagents. Those exceptions apply to directories added with the `--add-dir` flag at startup or the `/add-dir` command during a session.

```bash
claude --add-dir ../shared-library
```